**"needs additional permissions" from an MCP tool in Claude Code**

*A tool call failed with "needs additional permissions" and now `/mcp` wants me to authenticate. I've signed in again twice and nothing changed. What am I missing?*

The MCP server answered the call with a 403 `insufficient_scope`. In that case the call can fail with the message you saw, which names the scope the server wants, and `/mcp` shows the server as needing authentication.

Check whether the server's config sets `oauth.scopes`, the pinned list of OAuth scopes. If it does, Claude Code requests that list each time you authenticate, so signing in again won't pick up a scope absent from it. To fix that:

1. Add the named scope to `oauth.scopes`.
2. Restart Claude Code.
3. Run `/mcp` and authenticate the server once more.